An auth step should be a formality rather than a surprise, so a user designing a hosted agent hears about each credential early but hands it over later. If the job names Slack or GitHub, the credential implied by that MCP server is mentioned during design. Collection happens a single time at session setup, where `sessions.create()` binds it and a smoke test tries it out. This flag-then-collect pattern belongs to the Claude Managed Agents onboarding flow.